**A teammate restricted our self-hosted environment to a few people, and now Claude won't start anything new in our incident channels on Slack. Shouldn't it just fall back to the default?**

It doesn't fall back on its own. In Claude Tag, when a channel rule (a name pattern such as `inc-*`) has an environment that is later limited to some members or deleted, new sessions can't start in the channels that use it. The rule's page shows a warning.

To fix it, an Owner of your Claude organization opens the rule's page from the **Channels** tab under **Claude's access** at `claude.ai/admin-settings/claude-tag` and chooses either another environment or **Inherit**. A replacement must be self-hosted and open to every member of the organization.